Delegation is one of the four competencies in the 4D Framework for AI Fluency, alongside Description, Discernment, and Diligence. It means deciding what AI handles and what stays with you. For builders taking Claude Academy's AI Fluency for Builders course, Delegation covers decisions about what AI should and shouldn't handle in their builds. It forms the framework's outer loop together with Diligence.